The claude-code-monitoring-guide repository lists five customization tips for its Claude Code ROI report generation prompt. The metrics JSON embedded in the prompt should be adjusted to match actual telemetry data. Team-specific context can be added to the prompt text. A specific time period can be requested, the guide's example being "for June 1-7, 2025". Additional metrics like error rates or deployment frequency can be included. Claude can also be asked for comparisons with previous periods.